A manager at a budgeting app wants one figure for a quarterly review: how much of the support queue does the new Claude chatbot take off the human team? He also assumes the right goal is all of it.

The figure he wants is the deflection rate, the percentage of customer inquiries that the chatbot handles successfully without human intervention. The word "successfully" matters: only inquiries that the bot actually handled well belong in the count. A typical aim is 70–80 percent, not 100, and the right level depends on the complexity of the inquiries. The developer therefore looks at how complex the app's questions are before fixing a goal. Some queries do need a person, and a separate metric, escalation efficiency, checks that Claude recognizes and hands off those cases.